Posts on a houseplant forum get sorted into "pests," "watering," or "light." To force a one-word label, the developer ended each Messages API request with a half-written reply from Claude, "Category:", and let the model finish it. After the move to Claude Haiku 5.5, those requests fail with a 400 error, and turning thinking off changes nothing.

That trick is a prefill: a final assistant turn in `messages` that the model continues. Claude Haiku 4.5 accepts a prefill when thinking is off. Claude Haiku 5.5 rejects it with a 400 error whether thinking is on or off.

The request must now end `messages` with a user turn. A prefill that enforced an output format is replaced by structured outputs or, for classification, by tools with enum fields. The forum's job is classification, so a tool with an enum field listing the three categories fits.